**Is Claude Motion still in beta, or can my company's Team plan use it now?**

It has left beta. Anthropic's Claude changelog announced that Claude Motion is generally available on two account types: Team plans and Enterprise plans. A company on a Team plan therefore falls within the announced availability. Claude Motion is the Claude feature that animates your charts, text, shapes, and images, with Claude writing each animation as code. The changelog entry names only Team and Enterprise as the account types covered by this release, and it points readers to the Help Center for getting started.